An Anthropic API key can be created in the Claude Console even when no credit has been added. Having the key is not enough to use the API, however, because requests fail until credit is in place. The fix is to open the Billing page in the Claude Console and add credit there.